**Scripting project setup and triage**

Diego, a platform engineer at an energy company, sets up vulnerability scanning for each new service by clicking through the same screens. He wants a script to do it and to pull the open issues into a weekly summary.

The Claude Security API fits this job. Claude Security is in beta on Enterprise plans, and API access starts with a personal access token, which Diego creates under Claude Security settings. With the API he can list and read projects and findings, resolve and reopen findings, and create and manage projects and their repositories. The token acts as Diego: it can see and change only what he can. If his summary leaves out another team's project, the first thing to check is whether his own account can see that project, since the token has no wider reach.